Every release archive of self-hosted Claude Managed Agents contains `operator-guide.md`, the operator guide written for that version. Because the file is tied to a version, the copy in one archive describes the release that it shipped with. This is relevant to self-hosting in particular, since you run the server, its database, and your sandboxes, and you install each release yourself. Claude can read the file in order to help you operate the server.